`web_fetch_20260309` adds a cache-bypass option to the web fetch server tool on the Claude API. It sits between two steps that web fetch shares with web search: `web_fetch_20260209` and `web_search_20260209` add dynamic content filtering over their predecessors, and `web_fetch_20260318` and `web_search_20260318` add response-inclusion control. These versions are capability-keyed, which means the old and the new are both current and the choice depends on whether you need the added capability.